One logistics company tracks shipments with a tool that calls Claude Sonnet 5.5 directly on the Claude API, and a new regional team wants to reach the same model through Amazon Bedrock. The developer wonders whether the model string can simply be copied over.

For Bedrock it cannot, because the model ID for Claude Sonnet 5.5 depends on the platform:

| Platform | Model ID |
|---|---|
| Claude API | `claude-sonnet-5-5` |
| Claude Models on Google Cloud (Google managed) | `claude-sonnet-5-5` |
| Claude Models on Google Cloud (Anthropic managed) | `claude-sonnet-5-5` |
| Microsoft Foundry | `claude-sonnet-5-5` |
| Claude Platform on AWS | `claude-sonnet-5-5` |
| Amazon Bedrock | `anthropic.claude-sonnet-5-5` |
| Amazon Bedrock (bedrock-runtime) | `global.anthropic.claude-sonnet-5-5` |

Only the two Bedrock routes add a prefix. Claude Platform on AWS keeps the plain ID, so the team should check which AWS route it uses before setting the value in its configuration.